`reason_code` is an enum field on Claude Platform's Access Transparency events, the `anthropic_access` and `cmek_preserve` activities on the Compliance API Activity Feed. It states why Anthropic viewed or preserved an organization's content. The set of values is closed and has four members: `safety_review`, `incident_response`, `policy_violation_investigation` and `csae_report`. If Anthropic introduces a new code, it will update its published Access Transparency list.